One blended average is all that the draft report for a freight-booking assistant shows, although its Claude Mythos 5.2 traffic mixes one-shot rate quotes with long rerouting negotiations. The team has just fixed its client-side history rewriting, and the manager wants to see what changed.

The fix concerns preserved thinking, where the Claude API drops (`drop_block`) or rejects `thinking` blocks that follow an edited turn. A three-arm eval validation is reported per traffic class, so quotes and negotiations each get their own figures, side by side:

- three scores: the existing baseline, the unfixed harness with `drop_block`, and the fixed harness with `drop_block`
- token usage
- two drop counts: one from the unfixed run, one from the fixed run

Drops are counted as new blocks per conversation, identified by `signature`. A class whose conversations never replay thinking shows zero drops without proving anything.